An in-game dialogue service has two tiers. The premium tier asks Claude Opus 4.7 for quicker replies with `speed: "fast"`, and it has started failing while the basic tier on the same model works. The developer expected slower answers at worst.

Fast mode was removed for Claude Opus 4.7 on July 24, 2026. Requests to `claude-opus-4-7` with `speed: "fast"` return an error. Unlike Claude Opus 4.6, they do not fall back to standard speed.

Claude Opus 4.7 itself remained available at standard speed, which explains the healthy basic tier. Removing `speed: "fast"` gets premium requests answered again on the same model. To keep fast mode, the developer migrates that tier to Claude Opus 5 (`claude-opus-5`) or Claude Opus 4.8.